An organization that can't meet the data retention requirement of Claude Opus 5.6 can still give its executor, the model carrying out the task, an Opus advisor through the beta advisor tool. Opus 5.6 is a Covered Model, so it needs 30-day retention unless the organization qualifies for zero data retention with it. The replacement has to fall outside that category and be accepted by the same executors. Claude Opus 5.5 meets both conditions, so on the Messages API the `model` field in the advisor tool definition becomes `claude-opus-5-5`.